**After setting `NODE_EXTRA_CA_CERTS`: reload, retry, and read the log**

`NODE_EXTRA_CA_CERTS` gives Claude Code the path to a TLS-inspecting proxy's root CA certificate, and it is also the search term for diagnosing a failed setup. Once it is set in `~/.claude/settings.json` for the Claude Code VS Code extension (version 2.1.307 or later), run **Developer: Reload Window**. Then start a dictation recording or open the **Cloud** tab, and click **Reconnect** if it appears. Should the error return, run **Claude Code: Show Logs** and search for the variable name. When Claude Code can't use the certificate file, the matching line states the reason.